At a small studio making a board-game rules explainer, the lead programmer gets current Claude API guidance whenever he works in Claude Code. The studio's build-automation engineer works in a different environment and wants the same reference material there, without copying files off his laptop.

What the lead programmer has is the `claude-api` skill, an Agent Skill that gives Claude reference material for the Messages API and Claude Managed Agents (beta). It comes bundled with Claude Code and requires no installation there.

The same skill is also published in the open-source Anthropic skills repository at github.com/anthropics/skills. It can be installed from there in any environment that supports Agent Skills, so the engineer first confirms that hers does and then runs:

```bash
npx skills add https://github.com/anthropics/skills --skill claude-api
```